**Per-message effort as a system message**

Per-message effort takes the form of a `role: "system"` message placed in an ongoing Claude Fable 5.2 conversation. It adjusts effort, the control over how deeply the model thinks, and prompt cache hits survive the adjustment. The feature is in beta, and not every platform has it. Applications that currently vary `output_config.effort` from one request to the next should move that change into such a message wherever their platform offers support.